Volunteers at a bird-watching society want an agent to clean up their sightings database code, and the committee approved $25.00. An agent and an environment already exist. What is missing is one terminal command that starts the work with the limit enforced.

Claude Managed Agents handles this with a `budget` on the session creation request:

```bash
HEADERS=(
  -H "Content-Type: application/json"
  -H "x-api-key: $ANTHROPIC_API_KEY"
  -H "anthropic-version: 2026-10-21"
  -H "anthropic-beta: managed-agents-2026-04-01"
)

curl -X POST https://api.anthropic.com/v1/sessions \
  "${HEADERS[@]}" \
  -d '{
    "agent": { "type": "agent", "id": "agent_abc123" },
    "environment_id": "env_abc123",
    "async_tools": { "type": "enabled" },
    "budget": {
      "type": "limit",
      "max_list_cost": { "amount": "2500", "currency": "USD" }
    }
  }'
```

The last header is the beta header. `"2500"` counts cents and equals the committee's $25.00, a hard cap that is list-priced and USD only. The `agent` object names the existing agent by `id` and leaves `version` off. Because budgets are create-only, this request is the one place where the cap can be introduced.